Secret `mcp-tunnel`, in the namespace of the same name, is the default credential object to delete for a Helm install of an old Claude Enterprise MCP tunnel marked "This is a beta tunnel". The deletion comes after the old tunnel has been archived, and it is repeated for each Helm install of that tunnel. The command must not name `mcp-tunnel-3`, which identifies the new install.